**What do I have to handle myself if I skip the tool runner?**

*I want a person to approve each action before it runs, so I'm writing my own loop against the Claude API. What are the moving parts?*

Handling tool calls comes down to three jobs. First, parse the `tool_use` blocks, which carry Claude's requests to call a tool. Second, format `tool_result` responses that return each tool's output. Third, handle errors with `is_error`.

A manual loop is the right choice for your case: it suits human-in-the-loop approval, custom logging and conditional execution. Without such needs, the beta tool runner in Anthropic's SDKs takes over running the tools, wrapping errors and managing conversation state.